**Briefing: writing secret values for Claude Office add-in users**

The `update-user-attrs` command in the `claude-for-msft-365-install` plugin offers two ways to write per-user extension attributes through Microsoft Graph. They differ in where the values are exposed.

**Single command.** The first way patches one user, identified by UPN:

```bash
az rest --method PATCH \
  --uri "https://graph.microsoft.com/v1.0/users/<upn>" \
  --body '{"extension_c2995f3111e74882b7a7ef9def0a0266_<key>":"<value>"}'
```

For regions, project IDs and other non-secret keys, this is the usual choice. With `gateway_token` or `google_client_secret`, the value is recorded in shell history and in the transcript of the conversation.

**Bulk CSV.** The second way keeps values out of the chat. The admin builds `users.csv` with the UPN in column one and attribute keys as the remaining headers, leaving a cell empty to skip that attribute for that user. A script sends one PATCH for each user and non-empty key. On macOS and Linux it is `apply.sh`, started with `bash apply.sh` because its `read -a` array syntax is bash-only and a bare paste into zsh breaks. On Windows it is `apply.ps1`, run as `.\apply.ps1` in PowerShell:

```powershell
$EXT = 'extension_c2995f3111e74882b7a7ef9def0a0266_'
Import-Csv users.csv | ForEach-Object {
  $upn = $_.upn
  $_.PSObject.Properties | Where-Object { $_.Name -ne 'upn' -and $_.Value } | ForEach-Object {
    $body = @{ "$EXT$($_.Name)" = $_.Value } | ConvertTo-Json -Compress
    az rest --method PATCH --uri "https://graph.microsoft.com/v1.0/users/$upn" --body $body
    if ($?) { "OK $upn $($_.Name)" } else { "FAIL $upn $($_.Name)" }
  }
}
```

**Division of work.** The command directs Claude to save the script beside the CSV, and the admin reviews and runs it. Claude is to avoid running `cat` on either file and to report only how many writes succeeded and failed.